**Q: I'm new to the Anthropic Python SDK. I want a Claude Opus 5.6 call to run only in the US. Does that go in a header, in the messages, or somewhere else?**

It is a top-level argument of `client.messages.create`, alongside `model` and `max_tokens`. The argument is called `inference_geo`, it controls where model inference runs for that request, and the value for US-only inference is `"us"`:

```python
import anthropic

client = anthropic.Anthropic()

response = client.messages.create(
    model="claude-opus-5-6",
    max_tokens=1024,
    inference_geo="us",
    messages=[
        {"role": "user", "content": "Suggest three names for a hiking app."}
    ],
)
```

Claude Opus 5.6 accepts the parameter, as do other Claude 4.6 and later models. The other possible value is `"global"`, which lets inference run in any available geography.